**Confirming that a new Agent Proxy came up**

A 200 response within about 30 seconds is the sign that Claude Code's self-hosted Agent Proxy, a public beta, is ready after its `agent-proxy` systemd unit has been enabled and started. You get that response on the proxy's Linux VM with `curl http://127.0.0.1:8081/readyz`. A second check has to pass as well, and it runs under the proxy's account with the full path of that account's `claude` and the path of the Agent Proxy key file: `claude self-hosted-agent-proxy doctor --key-file <path>`.